**Keep or drop the effort message when retrying**

A manual retry on Claude Opus 4.8 that redeems fallback credit with a credit token retains the message that sets effort. Should a 400 error come back for that message, resend with neither the message nor the token. On Claude Sonnet 5, omit the pair from the start. A tokenless retry on either model simply excludes the message. These rules exist because Claude Sonnet 5 and Claude Opus 4.8 both lack the per-message effort feature.